**How do I tell the new computer toolset my screen resolution?**

*I've always sent `display_width_px` and `display_height_px`. Surely the newer version needs them too?*

It doesn't, and sending them breaks the request. With `computer_toolset_20260801`, coordinates are always in the pixel space of the screenshots that you return, so the entry takes no display settings. Five parameters from earlier computer use tool versions each cause an `invalid_request_error` on the Claude API:

- `display_width_px`, `display_height_px` and `display_number`, for the reason above.
- `name`, because the toolset version fixes the names of its member tools.
- `enable_zoom`, because zoom is now a member tool that you control through `configs`.

After you remove them, the entry can be as short as this:

```json
{ "type": "computer_toolset_20260801" }
```